Librarians at a regional consortium want subject tags for their whole catalog. The developer picked Claude Fable 5.1 on the guess that roomy input comes only with the priciest model.

Room is equal across these five models: each has a 1M-token context window and 128K max output. Base price is what varies, and Claude Fable 5.1, a legacy model, has the highest. For 10 million input and 2 million output tokens:

| Model | Input / output per million tokens | Job cost |
| :---- | :---- | :---- |
| Claude Fable 5.1 | $10 / $50 | $200 |
| Claude Fable 5.2 | $8 / $40 | $160 |
| Claude Opus 5.6 | $4 / $20 | $80 |
| Claude Sonnet 5.6 | $2 / $10 | $40 |
| Claude Haiku 5.5 | from $0.10 / $0.50 | from $2 |

The Haiku figure is a starting price, so that row is a floor.